Before recommending a model vendor, a product manager named Ilse wants to hear from companies that build on it, and not only from the vendor. She asks a colleague whether anyone outside Anthropic has spoken at its events about their own work.

Her colleague points her to Code with Claude San Francisco, held on May 6, 2026, where speakers from other companies were on the program. GitHub's Mario Rodriguez presented "Caching, harnesses, and advisors: Building on Claude at GitHub scale" together with Brad Abrams of Anthropic, so that session mixes an outside voice with an inside one. Arnab Bose of Asana is the only speaker listed for "Building with Claude Managed Agents and Asana AI teammates." Both talks are among the recordings at claude.com/code-with-claude/san-francisco, where Ilse can watch them.